**I assumed each Claude API organization webhook event shows up exactly once, but I logged the same one twice. Is that a bug?**

No, it is expected behavior. Organization webhooks, which are in beta on the Claude API, can deliver one event to an endpoint more than once. Your receiver has to tolerate repeats.

Spotting them is simple, because a repeated delivery keeps the same event `id`. That value is also sent in the `webhook-id` header, so you can read it from either place. Use it as your deduplication key: remember the IDs you have already handled, and when one comes back, skip the work while still returning a `2xx` status so that the attempt doesn't count as failed.